**Setting up a Go file for automatic tool loops**

A Go program that lets the Anthropic SDK manage Claude's tool calls refers to two package names, `anthropic` for message and parameter types and `toolrunner` for building tools. Each name comes from its own import path, and both paths include the `/v2` segment. The tool runner these imports enable is in beta. A typical file also pulls in `context`, `fmt` and `log` from the standard library:

```go
import (
    "context"
    "fmt"
    "log"

    "github.com/anthropics/anthropic-sdk-go/v2"
    "github.com/anthropics/anthropic-sdk-go/v2/toolrunner"
)
```